`401` from the Access Transparency transparency log endpoints (beta, Compliance API) means the key is invalid, deactivated or expired, and `403` means it lacks the required scope. `404` has more causes. It is returned when no key was sent, or when the key is neither a Compliance Access Key nor a Console Admin API key. A valid key gets it when the requested position is not available or when there is no log it can read. In that last case, an out-of-scope organization, a nonexistent one and one with no log yet look identical on purpose.